A tenant restriction in Claude for Government can only narrow access. The `Anthropic-Allowed-Tenant-Ids` header, which an agency's network appliance adds to list permitted tenants, never grants access to a tenant that the user does not already belong to. A user still needs valid credentials for one of the tenants on the list in order to get in.